A city library system is rebuilding its reading-recommendation service and hasn't settled on a language. The old catalog runs on Java, the website on Ruby, and a new contractor prefers TypeScript. One requirement is fixed: a request that Claude refuses should go to a backup model without hand-written retry code.

That requirement doesn't decide the language. Client-side fallback, middleware that resends a refused request to the next model in a developer-chosen list, ships in seven Claude SDKs: Java, Ruby, TypeScript, Python, PHP, Go and C#. All three candidates are covered.

The feature is in beta, and setup follows the same outline in each SDK: add the middleware to the client with the fallback models, then call the beta Messages method. Names and options differ by language, and the Client-side fallback reference page lists them for each SDK.